**Briefing: the Claude marketplace listing for Enrichr MCP Server**

*Subject.* The plugin is called Enrichr MCP Server. It appears in the Claude marketplace with an "Add to Claude" link, and the listing credits Tianqi Tang as its maker.

*Purpose.* As a Model Context Protocol (MCP) server, the plugin provides gene set enrichment analysis by way of the Enrichr API, and it supports working with more than one Enrichr library.

*Developer tier.* The listing shows the tier "Verified". The marketplace explains the label in these words: "Verified plugins come from developers whose identity Anthropic has verified." The verification described there concerns who the developer is.

*Tools.* Two tools are named in the listing's Tools section:

- `enrichr_analysis`
- `suggest_libraries`

*Output.* The format of results is configurable, with three choices on offer: detailed, compact or minimal. Separately from those formats, the server can export results to TSV (tab-separated values) files.

*Summary for quick reference.*

| Item | Value |
|---|---|
| Plugin | Enrichr MCP Server |
| Made by | Tianqi Tang |
| Developer tier | Verified |
| API used | Enrichr API |
| Tools | `enrichr_analysis`, `suggest_libraries` |
| Output formats | detailed, compact, minimal |
| Export | TSV files |